After each rehearsal, Oona, a community theater stage manager, has pages of pen-scrawled cues and numbered to-do lists. She photographs them and then types everything out for the crew.

Claude can transcribe handwritten text from images. In the Claude Cookbook transcription recipe, which uses the Anthropic Python SDK and `claude-opus-5-5`, an image of handwritten school notes went in with the prompt "Transcribe this text. Only output the text and nothing else." The notes came back as plain text with their numbered lists and line breaks, beginning "Levels of Cellular Organization" and "1) Cells group together to make tissue."

Oona's version pairs her base64-encoded photo, `notes_base64`, with the same instruction, where `client` is an `Anthropic()` instance:

```python
message_list = [{"role": "user", "content": [
    {"type": "image", "source": {"type": "base64", "media_type": "image/png", "data": notes_base64}},
    {"type": "text", "text": "Transcribe this text. Only output the text and nothing else."},
]}]
response = client.messages.create(model="claude-opus-5-5", max_tokens=2048, messages=message_list)
```